A warehouse-robotics firm keeps separate workspaces for its scheduling bot and its maintenance assistant on Claude Platform on AWS. The scheduling team wants an IAM role that fetches the cases Anthropic sends, and assumes that the role will see only scheduling work.

The role would call the Safety Cases API, which is in beta on Claude Platform on AWS and requires the Compliance API to be turned on. The calling IAM principal needs two sets of actions: the IAM actions for Safety Cases, and the two AWS STS actions that every caller needs. A policy with only the first set is incomplete.

The team's assumption about scope is wrong, because the Safety Case actions cover every workspace. The role would reach the maintenance assistant's cases as well, so the firm should limit which principals get these actions.